Four platforms share the same stable release of the feature that lets Claude's scripts invoke developer tools from a code execution container. A team on Claude Platform on AWS has it, as does a team on Microsoft Foundry (hosted on Anthropic), Claude Models on Google Cloud (Anthropic managed), or the Claude API. The feature is programmatic tool calling, and it needs `code_execution_20260120` or a later code execution tool version.